Nadia wants Claude Code sessions to read from Cloud Storage without changing anything. Her plan is to leave the service account's generous roles alone and trim the list of OAuth scopes instead.

That plan puts the limit in the wrong place. In the self-hosted Agent Proxy's secrets file, an entry with `identity: gcp_access_token` makes the proxy create access tokens as its own Google Cloud identity. The entry's `scopes` field limits the scopes that a request may ask for:

```yaml
gcp-access:
  identity: gcp_access_token
  allowed_hosts: [storage.googleapis.com]
  scopes: [https://www.googleapis.com/auth/cloud-platform]
```

To limit what a token can actually do, Nadia should rely on the identity's roles, not on `scopes`. She grants the proxy's service account only what the sessions' calls need, and treats `scopes` as a control over what requests can ask for.